**Two zero data retention arrangements, one abbreviation**

A statement such as "ZDR is available on request" is easy to misread when Anthropic offers more than one zero data retention arrangement for the Claude API. Location settles the meaning. While the beta Enterprise Frontier Safeguards arrangement (EFS ZDR) rolls out, first check whether the statement sits in the Enterprise Frontier Safeguards guide. Anywhere else in Anthropic's documentation, it should be read as referring to Legacy ZDR, not as a claim about EFS ZDR.